# How to stream structured outputs with the Claude Java SDK

Structured outputs have Claude answer in JSON that matches a schema, and the feature works together with streaming. A streamed response arrives in pieces across stream events, so the complete response has to be collected before the JSON is deserialized.

**Step 1: define the schema class.** Write it as a top-level class or as a nested class marked `static`. Deserialization is handled by the Jackson Databind library (`com.fasterxml.jackson.databind`), which can't create instances of non-static inner classes.

```java
static class BookList {
    public List<String> books;
}
```

**Step 2: hold generic collections in fields.** If the result is a list, put it in a field as `BookList` does. Java preserves generic type information for fields in class metadata and erases it in other scopes. For that reason the SDK can derive a schema from a `books` field typed `List<Book>`, while a local variable with the same type gives no valid schema.

**Step 3: accumulate the stream.** Use `MessageAccumulator` to gather the JSON strings as the events come in.

**Step 4: convert the result.** After accumulation is finished, call `MessageAccumulator.message(Class<T>)` with your class, here `BookList.class`. The call turns the accumulated `Message` into a `StructuredMessage`, which deserializes the JSON into your Java class automatically.

**Step 5: handle conversion errors.** Should the conversion from JSON to a class instance fail, the error message carries the JSON response itself, which helps in finding the cause. Where responses might include sensitive information, either keep the response out of your logs or redact the sensitive details from the error message.